Farah is designing a database table for a game studio that keeps its own record of what Anthropic sends for review. She needs to know how many states an item can be in, and whether there is anywhere to learn why one ended.

The Claude platform's beta Compliance API gives a review case two possible states. Its status, typed as `BetaComplianceReviewCaseStatus`, is either `BetaComplianceReviewCaseOpen` or `BetaComplianceReviewCaseClosed`. No third status is defined.

The explanation for an ending has its own object, `BetaComplianceReviewCaseCloseReason`, which says why a review case closed. Farah plans one column for the open or closed status and a second for the close reason. She also notes that a closed case can't be reopened, so her records will not move from closed back to open.